Self-managed sandboxed execution implements programmatic tool calling, the pattern where Claude calls tools from code, on a developer's own infrastructure. From Claude's perspective it matches client-side direct execution: Claude gets a code execution tool and a description of the available functions. The difference is that the code runs in a sandboxed container with security restrictions, for example no network egress. If tools require external resources, the developer needs a protocol for running tool calls outside the sandbox.